A service account key is a Claude Developer API key that acts as a service account instead of as a person. It works in one workspace, or in the set of workspaces where the role held by that service account allows API use. Archiving the service account ends the key: from then on, it no longer works.